To keep an agent from taking steps the user didn't ask for, Anthropic relies on its auto mode classifier, a safeguard that protects Claude and Claude Code. The company applies that same classifier to its proactive agent app, where it approves the agent's actions. This approval step is one of the safety measures that Anthropic lists for Claude Duet.